Zero data retention (ZDR) eligibility and stable status are separate questions, and one Claude feature shows the difference. It is stable on Claude Platform on AWS, Microsoft Foundry (hosted on Anthropic), Claude Models on Google Cloud (Anthropic managed) and the Claude API, yet it falls outside ZDR. The reason is its foundation: it runs on code execution containers, and data is kept for up to 30 days. That feature is programmatic tool calling, which lets Claude's code invoke a developer's tools using the code execution tool at `code_execution_20260120` or newer.